# Writing the System Prompt: Which Sentences Belong to Which Managed Agent

The `system` prompt of an agent in Claude Managed Agents (beta) needs different sentences depending on the shape of its work. Orchestration code is never part of the job: in a multiagent session the coordinator (the agent that delegates) gets delegation tools automatically and chooses when to call them, while the client creates one session and reads one stream.

**The workflow-run sentence.** Include it when the agent delegates work that splits into independent pieces. Such an agent should also have dynamic workflows, because a workflow run handles many pieces, such as hundreds of documents, better than a roster of subagents. An example: "When a request needs dozens of sources read, start a workflow run that reads them in parallel and combines the findings."

**The self-check sentence.** Include it when the agent answers questions one at a time: "Check your own work before you reply." It is one of three accuracy levers. The other two are supplying the needed documents and tools, and raising effort above the model's default through `model: {"id": ..., "effort": ...}`. On Claude Fable 5.2 and Claude Mythos 5.2, exceed `high` only where a gain is measured.

**When to omit the run sentence.** A Q&A agent whose single question requires many sources or files may delegate the reading to copies of itself. Leave the run sentence out and turn workflows off (Python SDK):

```python
multiagent={"type": "multiagent_20261001",
            "subagents": {"type": "enabled",
                          "predefined_agents": [{"type": "self"}]},
            "workflows": {"type": "disabled"}}
```

Two cases keep workflows on: a question that spans hundreds of documents, and a team of helpers or specialists that the user asked for, even one that handles a single item at a time.